A regional newspaper's copy-editing tool sends Claude a style guide revised once a year, a list of names in the news rebuilt each morning, and then the article. The developer wants a new names list to leave the stored style guide reusable.

Explicit cache breakpoints in the Claude Messages API fit this case. A breakpoint is a `cache_control` marker on a content block, and it caches the prompt up to and including that block. Automatic caching, the single top-level field, always targets the last cacheable block. Explicit markers are the better choice when sections change at different frequencies or when the developer must control exactly what is cached.

```json
"system": [
  { "type": "text", "text": "Style guide ...", "cache_control": { "type": "ephemeral" } },
  { "type": "text", "text": "Today's names ...", "cache_control": { "type": "ephemeral" } }
]
```

A request has 4 breakpoint slots, and this layout fills two.